**Troubleshooting: different eval cases fail each time after lowering Claude's effort**

*Symptom.* During an eval-driven cost-reduction search for a Claude-powered app, you lower the effort level (the Claude API setting that affects thinking depth) and run the eval twice. The cases that fail in the first run mostly pass in the second, and other cases fail in their place.

*Cause.* Lowered effort doesn't break a fixed set of cases. Shallower thinking fails wherever the margin is thin, so the failures move between runs. A list of failing cases from one run is therefore a poor description of what the effort cut costs you.

*What to avoid.* Per-case reads should never decide an effort cut. Seeing a particular case pass at the lower level doesn't clear the cut, and seeing a particular case fail doesn't condemn it, since either outcome may change on the next run.

*What to do.* Run the eval multiple times and compare aggregates. The evidence you need is aggregate non-inferiority: across those runs, the overall quality at the lower effort is no worse than the configuration it would replace.

*Whether to go lower still.* Expect diminishing returns. Each further step down in effort saves less than the previous one, and variance grows as you descend. Stop when the differences sit inside the noise band, the range of ordinary run-to-run variation on your eval.